Hana loops over her media group's subsidiaries to see where a connector is closed to requests. One row, where someone typed the subsidiary's name, fails with 400, and another fails with 404.

Both results follow from how the Claude API's Get Connector Request Block endpoint treats `organization_id`, the query parameter that lets a `read:compliance_org_data` or `read:org_audit` key created for all of a parent's linked organizations read a child organization. A value that is neither a UUID nor an `org_`-prefixed ID returns 400. An organization that is not a child of the key's parent, or one where the Connectors API is not available, returns 404. An unblocked connector or a missing `anthropic-beta: ce-connectors-2026-09-16` header also gives 404.

The beta Connectors API is for Claude Enterprise organizations only, without HIPAA readiness enabled, and not for Claude Platform (Claude Console) organizations.